Marco, a financial analyst, keeps one Claude Desktop on 3P session open for most of the working day. He has taken to quitting and reopening the app after lunch because he assumes his company's token goes stale.

His company uses a credential helper, an executable set with `inferenceCredentialHelper` that prints an inference token, so the restart is unnecessary. Before every turn, Claude Desktop looks at when the cached credential expires. If it has already expired, or is close to expiring, the app runs the helper again and only then sends the turn. Marco sees no sign-in prompt and doesn't have to relaunch anything.

One exception applies: when the administrator sets `inferenceCredentialHelperTtlSec`, the cache time in seconds, to 120 or less, Claude Desktop doesn't perform this check before each turn.